Two days into upgrading a warehouse inventory assistant from an older Claude version to Claude Opus 5.6, the only developer on the project is stuck. Something in her integration misbehaves, she has reread the Claude Opus 5.6 migration guide, and she is thinking of rolling back and shelving the work.

She has another option: contact support. Anthropic invites developers on Claude Platform to do so if they encounter any issues during migration to a newer Claude model. The offer is general, so it applies equally to moves to Claude Fable 5.2, Claude Mythos 5.2, Claude Sonnet 5.6 or Claude Haiku 5.5.

Three self-serve references are available to her as well. The API overview provides detailed specifications, the Models overview provides performance comparisons, and the Claude Platform release notes report API updates.